**What paths should I put in my agent's instructions for reading and saving files?**

*First week with Claude Managed Agents. The agent should read a CSV I uploaded and give me back a chart.*

Name two directories. A file uploaded through the Files API and mounted as a session resource appears in the session's sandbox under `/mnt/session/uploads`. That mount is read-only, so the agent can read your CSV there but can't save anything over it.

Results go in `/mnt/session/outputs/`. Files that the agent writes to that directory can be downloaded with the Files API. An instruction such as "read the CSV under `/mnt/session/uploads` and write the chart to `/mnt/session/outputs/`" covers both directions.